Short drafts work fine in a grant-writing assistant, but full proposals sometimes never come back. The developer had raised `max_tokens` very high on an ordinary non-streaming call, and now the request hangs and then times out with no reply at all.

A likely cause is the network between the app and Anthropic. Some networks drop idle connections after a variable period, and the request can then fail or time out without receiving a response from Anthropic.

For long-running Claude API requests, especially those over 10 minutes, consider the streaming Messages API or the Message Batches API. Avoid setting a large `max_tokens` value without one of them. In the Python SDK, streaming starts with `client.messages.stream(...)` in place of `client.messages.create(...)`. The Message Batches API takes the other route: the app polls for results.